Not every rejected Claude Messages API request is about an Agent Skill, so a good handler treats Skill problems one way and passes the rest up the stack. With the Python SDK, both kinds arrive as the same exception, and the message text separates them:

```python
client = anthropic.Anthropic()

try:
    response = client.messages.create(
        model="claude-opus-5-6",
        max_tokens=4096,
        container={
            "skills": [{"type": "anthropic", "skill_id": "xlsx", "version": "latest"}]
        },
        messages=[{"role": "user", "content": "Analyze sales data"}],
        tools=[{"type": "code_execution_20250825", "name": "code_execution"}],
    )
except anthropic.BadRequestError as e:
    if "skill" in str(e):
        print(f"Skill error: {e}")
    else:
        raise
```

The exception being caught is `anthropic.BadRequestError`, and `else: raise` keeps unrelated bad requests visible.